**Why a linked Claude doc asks for sign-in or is missing charts**

A visitor who is asked to sign in after following a link may be opening a Claude sheet, which always requires it, or an older doc. The cutoff is 4 PM PT on December 14, 2026: most docs made later open for people who aren't signed in. Those signed-out visitors miss charts, diagrams, comments, and some other parts. Having the link lets a person view the doc or sheet and nothing more. These conditions describe the "Anyone with the link" sharing option.